**`text` after `tool_result`: the reminder fallback**

A `text` block placed after the `tool_result` blocks in the same user message delivers a per-turn reminder on the Claude API when beta `mid-conversation-system-clear-at-2026-08-21` is not in use. Older copies remain untouched. On models with preserved thinking, such as Claude Fable 5.2 and Claude Haiku 5.5, the model acts on the newest copy, while removing an old one would be an edit that invalidates later reasoning. Sonnet 5.5 should not receive this form after every tool result either.

```text
user message content:
  tool_result block(s)
  text block (the reminder)
```